How a person verifies AI output and supplies context should follow from where the task sits. A user places the task on four continuums, one for each property of AI, and then chooses verification and context habits that suit those positions. The name for this practice in the AI Capabilities and Limitations course from Claude Academy is calibrated trust.